Marcus edits a museum newsletter and asks Claude for "short, friendly captions" for exhibit photos. Some captions run to three sentences and others read like jokes, so he keeps adding adjectives to his instructions.

Putting examples in the prompt addresses this directly. According to the evaluation set of the Claude Cookbook guide "Retrieval augmented generation" (July 2, 2024, written for Claude 3-era models), including examples reduces misinterpretation of instructions and leads to more accurate outputs from Claude. The technique is called multishot prompting, and that evaluation set pairs it with `<examples>` tags. Marcus can paste in captions that he already likes:

```xml
<examples>
A bronze bell from the old harbor, still bright after two centuries.
Hand-stitched sails, on view in the east gallery.
</examples>
```

His samples show what he means by short and friendly, which leaves less room to misread the instruction.